A 3D-rendering marketplace has its agent hand long render jobs to an external MCP server. One evening a session hits its spending limit, and the renders are cancelled, along with a script call that was still waiting for the application's answer.

The renders were MCP Tasks: calls that an MCP server runs for longer than the usual time limit for an MCP tool. Claude Managed Agents (beta, header `managed-agents-2026-04-01`) has a specific rule for them in sessions with async tools. At the cap of the session budget, if the only calls that run on a thread are MCP Tasks, the server cancels them and ends their scripts. It also closes those scripts' open calls, even calls that wait on you.

Open scripts can otherwise continue at the cap, so this case is an exception. Size the session budget so that long renders finish before the cap.